**We hit our spend limit, but our discounted costs are below it. Why?**

*We have a discount on Claude Models on Google Cloud (Anthropic managed), and I set a spend limit in the Claude Console to match our budget. Requests began failing earlier than my math predicted. What did I miss?*

Spend is counted at list prices, before discounts. The total measured against your limit is what the usage would cost without your discount, so it can reach the limit while your discounted cost is still lower.

Once a limit you set is reached, requests return the spend limit error. If that is the error you're seeing, review the limit at `platform.claude.com/spending/spend-limits` and choose an amount based on list prices for the usage you intend to allow.